To keep a record of coding conversations, a developer at a smart-thermostat maker wrote a shell wrapper that copies terminal output to a shared drive, and now has to push updates of it to every laptop. For a Claude Enterprise organization, the Compliance API's local sessions provide the conversation record without that wrapper.

Anthropic records each conversation server-side as the client's requests reach the Claude API. Nothing is installed on the user's device, and nothing is collected beyond the requests the client already sends. Capture is tied to the Compliance API being enabled for the organization, and it applies while users are signed in with their Claude Enterprise account.

The developer lists sessions with `GET /v1/compliance/apps/sessions/local` and reads a transcript with `GET /v1/compliance/apps/sessions/local/{session_id}/messages`, using a Compliance Access Key with the `read:compliance_user_data` scope.